**Why a plugin author would leave command hooks behind**

Validation that grasps context and intent, adapts to unexpected scenarios, needs no bash scripting and expresses complex logic without code: these are the reasons the plugin-dev hook migration guide gives for moving a Claude Code plugin away from script-running command hooks. The guide labels them natural language reasoning, better edge case handling, no bash scripting required and more flexible validation. According to the guide, all four come from prompt-based hooks, in which an LLM reasons over criteria written in plain language.